**The two copies of a memory store**

A memory store attached to a Claude Managed Agents (beta) session on a `self_hosted` environment exists in two places. The hosted store stays with Anthropic, which also keeps its version history. The working copy is a set of files that `EnvironmentWorker`, the SDK worker for Python, TypeScript and Go, downloads to `/mnt/memory/<store-name>/` and syncs on an interval. The `ant` CLI worker does not mount stores, and self-hosted sessions on Claude Platform on AWS or Claude Models on Google Cloud (Anthropic managed) cannot use them.

Traffic between the two copies is authorized by the work secret, `ANTHROPIC_WORK_SECRET`. Anthropic issues one per session; it permits reading and writing the stores attached to that session, along with posting the session's events. For that reason it goes only to the sandbox serving the session and stays out of images, shared volumes and logs.

For as long as the session lasts, the working copy is the operator's to look after. If sessions share a filesystem, the operator sets the permissions that keep one session out of another's files.

The distinction between copies explains how `read_only` behaves. It guards the hosted store against upload and leaves the local files modifiable. Suppose the agent runs `bash` and appends a line to a file from a `read_only` store. The hosted store is unaffected, yet the session's next tool calls see that extra line until the store next changes that memory. Disabling `bash`, or mounting the path read-only, closes this gap.

At teardown the worker deletes the working copy. A worker that is killed skips this step, so the files remain on the operator's filesystem.